To send a Claude API telemetry destination's traces back to the standard location, the base `endpoint_url` with `/v1/traces` appended, you clear the custom traces URL by updating it to `null`. At creation, `null` simply means no custom URL was given. Moving traces to a different path doesn't require registering the delivery headers again, provided that URL is the sole change. The field involved is `traces.endpoint_url`.

```json
{
  "traces": { "endpoint_url": "https://gateway.example.com/new/path" }
}
```